**Question:** `docker compose ls -a` shows two projects from my MCP tunnel's deployment directory. We're mid-compromise on Claude Enterprise. Does one logs command cover both?

**Answer:** Each project needs its own run. From the install's deployment directory, save the first project's logs:

```bash
(umask 077; docker compose logs --timestamps > ~/tunnel-logs.txt)
```

For every other project from that directory, repeat it with `-p <name>` placed before `logs` and a different output file:

```bash
(umask 077; docker compose -p <name> logs --timestamps > ~/tunnel-logs-2.txt)
```

Saving logs gets 1 minute at most. The files can hold sensitive data, so move copies to a safe system without holding up the stop of the stack.